A token endpoint that requires more than a self-hosted Claude Managed Agents server sends by default leaves you two remedies under the `oauth_exchange` supplier, which gets short-lived model gateway tokens. The default request holds `grant_type` and the assertion that your HTTP callback signed, and nothing else. The first remedy is to add `client_id`, `scope`, `params`, or `auth` beneath `exchange`. The second applies when those additions aren't enough: let the callback obtain the access token, place it in the `assertion` field of its reply, and leave `exchange` out of the settings file. The gateway then receives that field's value from the server.